`entry.type` on an item from `client.beta.sessions.resources.list(session.id).data` is a Symbol in the Ruby SDK, and it is the field to check before reading `entry.id`. Among the resources of a Claude Managed Agents session (beta), a memory store entry has no `id`. Comparing the type with `:memory_store` in an `unless` clause leaves those entries out of the printed list.

```ruby
client.beta.sessions.resources.list(session.id).data.each do |entry|
  puts "#{entry.id} #{entry.type}" unless entry.type == :memory_store
end
```